To remember what is deployed, a developer at a theater lighting rental shop keeps a hand-edited text file of version numbers for the software that connects Claude to the inventory tools. The file is stale, and two deployments no longer agree with it.

A Claude Enterprise MCP tunnel deployment can be identified directly, and the method depends on how it was installed. Releases are listed under their Helm chart version. If the install was made with `helm`, this command displays that version:

```bash
helm list -n mcp-tunnel
```

With Docker Compose, the developer opens the `.env` file in the deployment directory, reads the image digests (the `sha256:` values), and finds the release that lists the same ones. A `tunnel-client` digest of `sha256:c2c8d7e0b49f5cd892d76e9912d87a7c543d929425637d7d2fa7a57d1444f94b`, for example, matches release 3.0.0 of December 15, 2026.